**Choosing which added directory owns the short skill name**

Two outside directories can each supply Claude Code with a skill, a `SKILL.md` folder under `.claude/skills/`, called `verify`. Only one of them answers to the plain `/verify`, and the other has to be typed with a prefix, as `/<prefix>:verify` (a name available in Claude Code v2.1.309 or later). To make a particular directory's skill win the plain name over the other's, add that directory first. Claude Code decides by the order in which you used `--add-dir` or `/add-dir`.